Transport, auth, and client capability are three areas where a Zoom MCP design carries assumptions, and Claude is instructed to name those assumptions explicitly. The same skill lists ignoring client transport support and auth requirements among its common mistakes. This instruction is the fifth and last workflow step of `design-mcp-workflow`, the skill for designing tool-call workflows with Zoom in the partner-built Zoom plugin at anthropics/knowledge-work-plugins on GitHub.